**Changing how much Claude thinks before answering in Claude Code**

A Claude Code user who wants more or less reasoning ahead of each response has two controls to reach for: change the extended thinking settings, or adjust the effort level. The second control works through a behavior in which the model weighs the complexity of the task and chooses, step by step, whether thinking is needed and in what amount. That behavior is called adaptive reasoning, and the effort level is what controls it on models that support effort.